The `name` field in a Claude plugin's manifest, `.claude-plugin/plugin.json`, is what people use to install the plugin and refer to it. Three rules apply to the value: write it as lowercase words joined by hyphens, make it specific to the product, and never change it after release. A plugin for filing expense reports could set it this way:

```json
"name": "expense-reports"
```